**Q: When does claude-automation-recommender suggest a security-focused subagent, and can that agent edit my code?**

This skill in the claude-code-setup plugin recommends its security-reviewer subagent, a specialized Claude instance for security-focused code review, on any of four kinds of evidence:

- auth code, shown by `auth/`, `login` or `session` patterns
- payment processing, shown by `stripe`, `payment` or `billing`
- user data handling, shown by `user`, `profile` or `pii`
- API keys in code, shown by environment variable patterns

The template is meant to catch OWASP vulnerabilities, auth issues and data exposure. It runs on sonnet with only Read, Grep and Glob. It has neither Write nor Bash, because the template keeps it read-only for safety.